**`repeat` on the `key` tool arrives uncapped**

`repeat` sets how many times the `key` tool presses a key, and the beta computer toolset in the Claude Python and TypeScript SDKs puts no limit on it. The same is true of `duration` and `scroll_amount`. Your driver picks what it will honor and refuses the rest with `ToolError`, without lowering the number. The ceiling of 50 in this TypeScript method body is an arbitrary choice:

```typescript
const repeat = input.repeat ?? 1;
if (repeat > 50) {
  throw new ToolError(`repeat ${repeat} is too large`);
}
await this.display.press(input.text, repeat);
```

Treat a multi-minute `wait` or a point outside the screenshot the same way.